During a trial of a remote cooking-class app, an instructor sees only a black box where her own face should be. Later a student says the picture keeps freezing. The junior developer on call wants a likely place to begin for each complaint in this Zoom Video SDK app.

The Video SDK triage intake in the Zoom plugin for Claude attaches a hint to both symptoms. According to the intake, video not rendering or a black self-view is often caused by browser or device permissions, or by lifecycle ordering. The word is "often", so these are common causes and not the only ones. For performance, latency and freezing problems, the intake notes that browser differences matter.

The developer therefore checks the instructor's permissions and the app's lifecycle ordering, and asks the student which browser he uses.